**Two ends of the lifecycle in GrowthBook Skills: designing a test and removing a flag**

GrowthBook Skills, a plugin offered in the Claude plugin marketplace, supplies domain skills meant to span the whole GrowthBook lifecycle of feature flags, experimentation and product analytics. By its listing's account, it links straight to the GrowthBook REST API so that users can work on flags and experiments from inside their editor, in natural language. Experiment design and stale flag cleanup are two of the six areas that the listing names; the others are flag creation, targeting, rollouts and dependency auditing. Comparing those two shows how wide the range is.

| | Experiment design | Stale flag cleanup |
|---|---|---|
| Command | `/growthbook:experiment-design` | `/growthbook:flag-cleanup` |
| Purpose | Plan an A/B test | Safely remove stale flags |
| Skill group | Experimentation skills | Flag management skills |
| What is involved | Hypothesis framing, metric selection, sample-size estimation | Archiving or deleting, with automated code-reference inlining |

Experiment design is guided work. The skills take the user from stating a hypothesis and choosing metrics through to estimating the sample size, with the stated aim of a statistically rigorous test, and what they hand off is a launchable spec.

Cleanup concerns flags that already exist and have become stale. A flag can be archived or deleted, and the listing describes this as done safely, with the inlining of code references automated.